Helpers and Pipes are the two Zoom Video SDK components that the partner-built Zoom plugin's Linux architecture guide contrasts. A Helper controls your own streams: calling `startVideo()` on the video helper starts your camera. A Pipe delivers the streams of other users: getting a participant's video pipe and subscribing to it receives that person's video.

```cpp
videoHelper->startVideo()            // Helper: starts YOUR camera
user->GetVideoPipe()->subscribe()    // Pipe: receives their video
```